A Legacy ZDR workspace gets no access to the Cyber Verification Program unless the organization has a data retention exemption that covers the program. The exemption is Anthropic's authorization to use Claude Fable or Claude Mythos models under Legacy ZDR. Without it, the workspace's requests get standard cyber safeguards, and the Claude Mythos models that come with the program aren't available. This holds even for a workspace that was moved to Legacy ZDR from Enterprise Frontier Safeguards (EFS, in beta).